An HR software company has an internal page showing who each cloud conversation with Claude belongs to. It crashes on a few rows because the owner's email is empty, and those rows turn out to be former colleagues.

In the Compliance API for Claude Enterprise, a remote session is owned by a user or by an agent, never both. On a user-owned session, `user` holds the owner's `id` and `email_address`, while `agent_id` and `started_by_user` are `null`:

```json
"user": {
  "id": "user_01WxYzAbCdEfGhJkMnPqRsTu",
  "email_address": "user@example.com"
},
"agent_id": null,
"started_by_user": null
```

The `email_address` is `null` when the user is no longer a member of an organization that the key can read. The developer can key the page on the owner's `id` and treat the email as optional.